**Briefing: four challenges of the MVP stage**

In "The Founder's Playbook: Building an AI-Native Startup," Anthropic calls speed and judgment a founder's prime directives during the minimum viable product (MVP) stage. The guide lists four challenges for AI-native founders.

**Agentic technical debt.** Some technical debt is appropriate at this stage, the guide says, on the understanding that it is managed before scaling. Such debt builds gradually and can be cleared over time or in a dedicated sprint. AI technical debt compounds instead: when specs and architectural constraints are not written where the AI can read them, each session re-derives foundational decisions from scratch, and those decisions drift.

**Falling for false product-market fit.** The guide warns that early traction is a different thing from product-market fit. Launch energy comes from ephemeral forces, such as the founder's friends, prospective buyers at an investor's other portfolio companies, or a spike driven by a Hacker News headline. None of them reliably predicts week six or week twelve, when the initial boost has faded.

**Zero-friction scope creep.** The real cost of engineering time traditionally held scope in check. According to the guide, that check no longer exists in the same way when a feature takes an afternoon instead of a sprint. Each addition looks defensible, but a product that sprawls past its original boundaries puts direction and momentum at risk.

**"Insecure by inexperience."** Agentic coding tools, in the guide's words, "generate code that works, not code that is inherently secure." Vulnerabilities stay invisible until they are exploited, so a first-time founder has no natural feedback loop signaling that something is wrong.